**Q: I'm new to this and no good at writing briefs. Am I right that I can just ask Revnu for help in everyday language through Claude?**

Yes. According to the Revnu connector's listing in the Claude marketplace, users ask in plain words, and it gives two examples: "get us more customers" and "why aren't signups growing?" Revnu, an AI growth agent, then picks up the job with its own memory of the company, its ICP (ideal customer profile) and what has worked before. Revnu does the work and reports back in the conversation. Anything it prepares to publish, post, launch or send goes to the user's review queue for approval.